**`tool_addition` and `tool_removal` blocks**

A `tool_addition` or `tool_removal` block adds or removes a tool in a running Claude API conversation without touching the `tools` parameter. The block goes in a system message appended to the conversation, and the request needs the beta header that applies to the case. On models with preserved thinking, such as Claude Opus 5.6, this keeps existing thinking valid. Use the same method when an MCP server or a plugin connects.